**Five teams here create their own Claude Platform workspaces. Is there a central way to get the same EFS choices on each one?**

*Right now I message every team lead a checklist and hope they follow it.*

There is. Enterprise Frontier Safeguards (EFS), a beta feature that you set up in the Claude Console, supports an organization-wide policy so that new workspaces use EFS controls. In the policy, you select the settings for new workspaces once, at the organization level. Setting one is optional: it's the one part of the five-part EFS setup that is marked that way, and you can turn on EFS workspace by workspace without it. The policy covers new workspaces and leaves the workspaces that you already have unchanged.